A recruiting software company retires a vendor and wants the vendor's credential out of Claude's reach. The removal script sends `DELETE`, gets a `503`, resends, sees `404` and logs success. A week later the credential is still visible.

In the Claude Tag API (beta, Claude Enterprise only), the ID of a credential in a Claude Tag Bundle isn't permanent. When a person replaces the credential's secret in claude.ai, it gets another ID, and the old one returns `404`. That status alone is no evidence of deletion, even on a resent `DELETE`.

To be sure, the script lists the Bundle's credentials and searches for an entry with the same name and the same hosts. A match gives the current ID to send the `DELETE` to. Only when the ID change is ruled out does the `404` mean that the credential is already gone.